**`served_version_id` compared with `latest_version_id`**

`served_version_id` and `latest_version_id` are two fields of a `BetaPlugin` object in the Claude Enterprise Plugins API. The first names the version claude.ai serves to members, and the second names the newest version. They differ for as long as the newest version is not the served one. A version saved in claude.ai that is still waiting for its content scan is one case that produces the mismatch.

```json
"latest_version_id": "pluginver_01KaZmQpRsTuVwXyZ2b4c6d8",
"served_version_id": "pluginver_01K9wPcHd4Rm2Tx8Vq6Ln3Sb"
```